A bioinformatician points Claude's private connection at a server on `127.0.0.1` and is told that the address is not private, which strikes her as odd.

The message, `IP validation failed: <ip> is not a private address`, comes from mcp-proxy, Anthropic's proxy in the MCP tunnel set up by the mcp-tunnels plugin's `/create-docker-mcp-tunnel` command. It means the upstream, the MCP server receiving the traffic, resolves outside RFC1918 space (`10/8`, `172.16/12`, `192.168/16`). Both `127.0.0.1` and public IPs fall outside it, and the proxy refuses loopback and public upstreams by default as SSRF protection.

The command gives two fixes. She can run the upstream as a Compose service on the proxy's network. Otherwise she can set `upstream.allowed_ips` narrowly and deliberately, avoiding `0.0.0.0/0` outside local testing. A config edit needs `docker compose restart mcp-proxy` to take effect.